**`usage.fallback_credit`**

`usage.fallback_credit` is the outcome object of fallback credit, the Claude API beta for retrying a refused request on another model without paying to cache the conversation twice. It is available with the `fallback-credit-2026-07-01` beta. The object describes only the response that carries it. In a streamed response it is delivered twice, first in `message_start` and again in the final `message_delta`.